`contextual-rag-lambda-function` contains a Lambda function that accompanies the Claude Cookbook guide "Enhancing RAG with contextual retrieval" (September 13, 2024). It gives AWS users a starting point for contextual retrieval, the approach of adding context to chunks to improve RAG accuracy. GCP users are directed instead to spin up their own Cloud Run instance and follow a similar pattern.